**Q: What's the recipe for dependable tool calls on Claude Fable 5.2, given that forcing is off the table?**

Claude Fable 5.2, like Claude Opus 5.6, returns a 400 error for `tool_choice` types `any` and `tool`, so combine these steps. Leave `tool_choice` at `auto`. Spell out in the prompt when the tool applies. Turn on strict tool use so every completed call matches the `input_schema`:

```json
{
  "name": "get_weather",
  "description": "Get the current weather in a given location",
  "strict": true,
  "input_schema": {
    "type": "object",
    "properties": { "location": { "type": "string" } },
    "required": ["location"],
    "additionalProperties": false
  }
}
```

Finally, inspect the response. Claude Fable 5.2 might still answer without calling the tool, so look for a `tool_use` block in `content` and handle its absence.